Suppose a user mentions their sector in conversation and then starts configuring Anthropic's `regulatory-legal` plugin. Claude is instructed to ask permission before putting that detail into the profile, because only what the user types or approves may enter the configuration. Personal Claude history, other conversations and the CLAUDE.md in the user's home directory are not read, and the professional profile starts fresh from the user's answers. These limits come from the plugin's cold-start-interview skill in the `claude-for-legal` GitHub repository.